`timeout` and `streamIdleTimeout` divide the work on a streaming request in the Anthropic TypeScript SDK. For streams and file downloads, `timeout` limits only the wait for response headers, and it never ends a stream that is already under way. After the start, `streamIdleTimeout` applies: by default the stream fails after 5 minutes with no data. It takes milliseconds, or `null` for no limit, on the client or on a request. On Node.js, `fetch` has a separate 5-minute limit of its own.

```typescript
const client = new Anthropic({ streamIdleTimeout: null });
```